**Timeline: A Serious Adverse Event From Site to FDA**

Anthropic's clinical-trial-protocol skill (anthropics/healthcare repository) sets out the following deadlines for a serious adverse event (SAE) in the preliminary protocols it drafts. They are not regulatory advice.

**Within 24 hours of the site's awareness.** The site phones or emails the sponsor's safety contact, and this first report may be preliminary. Non-serious events instead travel by scheduled data transmission, typically weekly or monthly, and the sponsor watches them for trends and signals.

**Within 24-48 hours.** The complete SAE form follows. It holds the study ID, initials, age and sex; the event term, dates and outcome; the seriousness criterion met; the Common Terminology Criteria for Adverse Events (CTCAE) grade; relationship; expectedness; action taken with the intervention; concomitant medications and procedures; and an investigator narrative.

**Typically within 5-10 calendar days.** Unexpected related SAEs reach the institutional review board (IRB), on whatever schedule it requires. Deaths and protocol deviations involving increased risk are also reportable to it.

**7 calendar days.** The sponsor files the initial FDA report for a fatal or life-threatening unexpected related SAE, with follow-up at 15 days. Drugs use IND Safety Reports (21 CFR 312.32) and devices use IDE reports (21 CFR 812.150).

**15 calendar days.** Other unexpected related SAEs are due to FDA.

An event that is serious, unexpected and related is a Suspected Unexpected Serious Adverse Reaction (SUSAR). It receives expedited reporting: the sponsor reports it to FDA within regulatory timeframes, and investigators at all sites are notified.

**Afterward.** Follow-up reports go in as information arrives, and a final report is sent when the SAE resolves or stabilizes.

**Annually.** SAEs are summarized in the IRB's continuing review and in the IND/IDE annual report.